To have content recorded in the OpenTelemetry spans that the Anthropic PHP SDK emits for Claude API calls, configure the client when you create it. The setting is nested two levels down: the `openTelemetry` option holds a `traces` array, and that array holds the key `contentMode` with the value `'content'`.

```php
use Anthropic\Client;

$client = new Client(
    openTelemetry: [
        'tracerProvider' => $tracerProvider, // an existing TracerProvider
        'traces' => ['contentMode' => 'content'],
    ],
);
```